**I'm writing a mock for tests. What does a Claude API response with a diagnosed cache miss look like?**

Cache diagnostics puts its result in a top-level `diagnostics` key, a sibling of `id`, `content` and `usage`. This response shows a changed system prompt:

```json
{
  "id": "msg_01Xyz...",
  "type": "message",
  "role": "assistant",
  "content": [{ "type": "text", "text": "..." }],
  "usage": {
    "input_tokens": 42,
    "cache_read_input_tokens": 0,
    "cache_creation_input_tokens": 41850,
    "output_tokens": 210
  },
  "diagnostics": {
    "cache_miss_reason": {
      "type": "system_changed",
      "cache_missed_input_tokens": 41850
    }
  }
}
```

In `usage`, nothing was read from the cache and 41850 tokens were written to it. Avoid asserting that `cache_missed_input_tokens` equals a `usage` figure, because it's an estimate. Add fixtures for `"diagnostics": null` and the pending `{"cache_miss_reason": null}` as well.